"Can we just switch off the duplicate-token check?" asks a developer whose airline baggage-claim assistant keeps losing Claude API access. Its token file is rewritten less often than the SDK renews its access.

The assistant uses Workload Identity Federation (WIF): the Anthropic SDK rereads `ANTHROPIC_IDENTITY_TOKEN_FILE` at each exchange and trades the JWT for a short-lived Anthropic token. JWTs with a `jti` claim are single-use by default, so a stale file produces `jti_reused`.

The first remedy is faster rotation. Replace the identity token well within the lifetime of the minted Anthropic token, so a fresh JWT is waiting whenever the SDK refreshes.

Disabling `check_jti` is the last resort, meant for token sources that cannot rotate that often. The setting belongs to the federation issuer (the registered identity provider), so turning it off removes replay protection from every rule on that issuer, including rules serving other workloads.